# Can Claude search the web or run code in a batch?

Yes. A batched Claude request can use web search and code execution, along with the rest of the server tools, which are web fetch, MCP connectors, advisor, and tool search. Tool use in general carries over from ordinary Messages requests. What does not carry over is Async tools: remove the `wait_20261101` tool and any `status` set on a `tool_result` block before submitting, because either one triggers a validation error from the Message Batches API.